**Is Claude itself running inside the container that Claude Managed Agents gives my session?**

No. Claude Managed Agents keeps the agent loop and the tool execution in separate places. The loop, which consists of Claude plus its tool calls, runs on Anthropic's orchestration layer. The container is an isolated compute instance that serves as the workspace for the agent's tools: bash, file operations and code all execute there.

Tool calls connect the two. Suppose the agent needs to list a directory. The loop on the orchestration layer issues a bash tool call, and the command executes in the container. The container hosts the tools' activity, while the loop stays outside and acts on it through those calls.